**Token revocation on the wrong tunnel** follows a Claude Enterprise MCP tunnel domain or ID correction in which another tunnel was involved. Its scope is two groups: tokens that the corrected install used on that tunnel, and tokens that the install's added hosts used there. One exception narrows it: a token stays if one of the wrong tunnel's installs still uses it. An Owner carries out the revocations on the wrong tunnel's page.